**Two engineers talk over a finished eval**

Priya had just finished a session of `/claude-api build-eval`, the claude-api skill's workflow for building an eval: a set of inputs, a runner that sends them through a Claude-powered app, and a grader. Her colleague Tomas asked why she planned to commit it.

"We have our number," he said. "Isn't the job done?"

"One number describes today's app," Priya answered. "The eval earns its keep when we run it again: after the next prompt rewrite, against next quarter's traffic, or on the next model. If this were a one-off that nobody planned to rerun, I'd choose not to commit. Ours isn't."

Tomas pointed at the `traces/` folder under `.claude/hillclimb/<flow>/`, which holds the transcripts of the runs. "Those too?"

"There's an option for that: the recommended contents plus `traces/`. It's worth taking only when the transcripts are themselves evidence we want in the repo. Nobody here needs them for that, so I'm leaving them out."

"And the script that makes `report.html`? I can't find it in our tree."

"It wouldn't be there. `shared/evals/report/build-report-lite.mjs` ships with the skill. It's 15 KB and has no dependencies, so if we want the eval to be fully self-contained, I copy it into the eval directory we commit."

Tomas thought that was cheap enough and asked what came after the commit.

"We built this to hill-climb, meaning we keep changing the app to push the score above the baseline. With the eval and the baseline score in hand, the workflow for that is `/claude-api hillclimb`."